**Cleaning up Custom UI objects after a Zoom meeting**

Once a meeting ends, an app that provides its own meeting window through the Zoom Meeting SDK for Windows releases its Custom UI objects from the inside out. Render slots go first, through `pContainer->DestroyAllVideoElement()`. The rendering surface that held them follows, via `pMgr->DestroyVideoContainer(pContainer)`. If the app made a share render for screen shares, `pMgr->DestroyShareRender(pShareRender)` removes it third. According to the partner-built Zoom plugin in the anthropics/knowledge-work-plugins repository, the last step is global cleanup of the manager itself, done by `DestroyCustomizedUIMgr(pMgr)`.